**I'm new to this. Who is the AI for Science Program actually meant for, and does it matter that our team are biologists rather than AI people?**

Anthropic designed the AI for Science Program, its free API credit offering for scientists, for researchers attached to research institutions who work on high-impact scientific projects, especially in biology and life sciences. Your team's background does matter, and in two areas: the evaluation weighs credentials in your subject area and credentials in AI. Those sit alongside scientific merit, potential impact and technical feasibility. The application form asks for details about your team, so describe your biology expertise and whatever AI experience your members have.